Some tasks are self-contained enough that you can hand them to Claude, move on to something else, and look at the outcome later. For that kind of async delegation, Claude Code can run the task in a fresh sandbox in the cloud, cloned from GitHub, instead of in the session open in your terminal. These runs are called cloud sessions.